A docx or pptx artifact in a hillclimb eval report (claude-api skill, state schema v2) shows up as a download/open chip, the display for `file` and `url` attachments. Content in a `<pre>` comes from `json`, `text` or `code`. A sandboxed scrollable iframe holds `html`, and a scrollable embed using the browser's native viewer holds `pdf`. Pictures that render inline are `image` or `svg`. Whichever display is used, the reader can collapse or reveal it with a Hide/Show toggle. These values belong to the `kind` field of `Attachment`.